Before approving a new add-on for his team, an IT manager at a school district writes a short inventory of what it exposes. His team already uses Rapid7 and has asked to connect that data to Claude, so he needs to know how many tools come with the connection and how they are arranged.

The add-on in question is Rapid7 Platform MCP, a plugin in the Claude marketplace that connects an AI product to Rapid7 data through a secure MCP gateway. Its listing shows ten tools, split into two groups by prefix. Four sit under `mcpidrcore`, and their names begin with `mcp_idr_core_`. The other six sit under `mcplogsearch`, with names beginning `mcp_log_search_`. His inventory entry reads: ten tools, four `mcpidrcore` and six `mcplogsearch`.